Where is the switch that makes a declined turn go to a backup model? An engineer at a concert-ticketing firm asks this after moving the fraud-review assistant onto Managed Agents and finding nothing to set.

There is no such switch there. Server-side fallback, which has the API rerun a refused request on another model, is not available with Managed Agents. The Messages API is the only API that offers it. It is in beta, on select models, and on two platforms: the Claude API and Claude Models on Google Cloud (Anthropic managed).

That leaves the engineer two paths. The assistant can stay on Managed Agents and handle the refused turn itself. Or the work can run through the Messages API on either platform, with a supported model such as Claude Opus 5.6, the `fallbacks` field and the `server-side-fallback-2026-07-01` beta on each request.